**Q: Claude called `wait` while my async tool is still running. Do I reply to it now and keep a request open for four minutes? (Messages API)**

Neither. With async tools, `wait` is the tool that Claude calls when it has nothing else to do or say until a slow tool's result arrives. Your application leaves that call unanswered until the slow tool finishes, and no request to the Messages API is open in the meantime. Take a 4-minute `run_tests` call that you answered with `status: "running"`: after the response containing the `wait` call, you send nothing while the tests run. When they finish, your next request carries a `tool_result` for `wait` and a second `tool_result` for `run_tests` with the outcome.